**Q: First plugin here, so bear with me. People who install my Claude Code slash command will want different settings. Where should their preferences live, and what happens if they never set any?**

The pattern shown in the marketplace guide of the plugin-dev plugin's command-development skill uses a user config file at `.claude/plugin-name.local.md`, with the settings held in its YAML frontmatter (the block between `---` lines). The command first declares its defaults; the template uses `verbose: false`, `color: true` and `max_results: 10`. It then checks whether the file exists. When it does, the user's values are read. When it is missing, the command runs on the defaults and tells the user how to customize:

```bash
echo "Using default configuration"
echo "Create .claude/plugin-name.local.md to customize"
```